While writing an inventory of what lives on staff laptops, an IT specialist reaches a blank row: after someone signs in to their mail or an internal tool through Claude, where does that sign-in end up?

For Claude Desktop on Claude for Government, the answer depends on how the server was added. OAuth tokens for the built-in Microsoft 365 connector and for administrator-added connectors are stored on each user's device, encrypted with operating system encryption: macOS Keychain on Mac and DPAPI on Windows. A user's sign-in to a server that a plugin declares is stored differently, and on Windows and Linux it is not encrypted. The specialist therefore needs two rows, one for connector tokens and one for sign-ins to plugin-declared servers. The operating system encryption that protects connector credentials does not apply to conversation content.